**List Deployment Runs (`GET /v1/deployment_runs`)**

List Deployment Runs is a beta endpoint of the Claude API for Managed Agents. A `GET` request to `/v1/deployment_runs` returns two fields. `data` is an array of `BetaManagedAgentsDeploymentRun` objects, each recording one run that a deployment produced. `next_page` is an opaque cursor for fetching further results.

```bash
curl https://api.anthropic.com/v1/deployment_runs \
    -H 'anthropic-version: 2026-10-21' \
    -H 'anthropic-beta: managed-agents-2026-04-01' \
    -H "Authorization: Bearer $ANTHROPIC_API_KEY"
```